Hana joined a support engineering team last month. A customer reports slow checkouts, and she knows the answer is somewhere in production telemetry, but she has not yet learned how to write queries against it.

The Bronto connector gives Claude direct access to live telemetry, and Hana can describe what she is looking for in words. According to Bronto's marketplace listing, Claude then works the way an engineer would. It finds the relevant datasets, inspects their schemas and field values, and builds precise filters. After that it either searches raw events or aggregates them into trends and percentiles. The listing's point is that the user does not need the query language up front. Hana might ask which checkout requests were slowest this morning and let Claude work out the datasets and filters.